**Q: What mechanism lets some Claude models know how much room they have left, and which models get it?**

The feature is context awareness, and only Claude Sonnet 4.5 and Claude Haiku 4.5 have it. The Claude API injects two tags itself. The system prompt of every request states the total context window:

```xml
<budget:token_budget>200000</budget:token_budget>
```

After each tool call, a second tag reports the remaining capacity:

```xml
<system_warning>Token usage: 35000/200000; 165000 remaining</system_warning>
```

You enable nothing and never send these tags yourself. No other model receives them; for an explicit budget, use task budgets (beta) on a model that supports them. Claude Sonnet 4.5 is retired on Anthropic-operated platforms, and partner-operated platforms set their own retirement schedules.